**Inference hooks: send, hold, decide**

Inference hooks put an organization's own AI security server between submitted content and Claude. The feature sends each checked item (prompts and tool calls by default) to that server, holds it, and waits for a verdict of allow or deny before Claude processes it. This exchange is called the verdict round trip. The organization picks the server. Only Claude Enterprise organizations can use Inference hooks, and configuring them takes the `organization:manage` permission, which the Owner and Primary owner roles hold and the Admin role does not.